**Q: I run a shop and just tried the weekly growth brief. Will Claude put it on my calendar automatically from now on?**

No. The marketing-monday skill in Anthropic's Small Business plugin, which produces the weekly growth briefing, tells Claude to offer a weekly run and to ask only once. The schedule gets set only if you give an explicit yes, and Claude is then supposed to confirm the day and time with you. If you say no, or simply don't answer, the instruction is to move on and not raise the question again in the same run. The skill lists this among its approval gates ("The cadence is set only on an explicit yes") and repeats it as a rule against asking about the schedule more than once.